**`details.content.response` in Get Review Item**

`details.content.response` is the model's Message inside a Get Review Item result from the Claude API's beta Compliance API. In the sample 200 response it has `"type": "message"` and `"role": "assistant"`, with fields including `id`, `container`, `content`, `context_management`, `model`, `stop_reason`, `stop_sequence`, `usage`, `incomplete_content` and `input_transformations`. An excerpt:

```json
"model": "claude-opus-5-5",
"role": "assistant",
"stop_reason": "end_turn",
"stop_sequence": null,
"type": "message"
```

Thinking blocks and unpublished fields are removed. The value is null when no response was stored.